**Q: GitOps question. When is it safe to leave auto-sync on during a database restore of self-hosted Claude Managed Agents, and if it has to go off, when does it come back?**

Turn it off before you touch anything else. Keeping agents paused through a restore depends on things staying stopped, and a tool such as Argo CD with automated sync enabled can undo your changes and restart what you stop, such as a `cma-dispatcher` Deployment that you scaled to 0 so that no sandboxes would start.

Two conditions must both hold before sync goes back on: everything is running again, and the configuration that the tool syncs from matches what you deployed. A changed value such as `dispatcher.retentionDays` set to `0` is part of what you deployed, so it has to match as well.